**Checklist before shipping Java code that branches on raw JSON from the Claude API**

The Anthropic Java SDK gives you two raw-value types in `com.anthropic.core`. A `JsonField` is what a response's underscore-prefixed method, such as `_id()`, returns. A `JsonValue` is an arbitrary JSON value, such as an undocumented response property. Check each kind of code against its list.

**Code that holds a `JsonField`**

- Absent and null are handled separately. `isMissing()` means the property isn't in the JSON response, and `isNull()` means it was sent as a literal null.
- The remaining branch reads the value with `asString()`, which returns `Optional<String>`, or with another method such as `asNumber()` or `asBoolean()`.
- A value outside the documented type has a path. For a field named `id`, `id.asUnknown().map(value -> value.convert(MyClass.class))` tries to deserialize it into your own class and yields `Optional<MyClass>`.

**Code that calls `accept(...)` on a `JsonValue`**

```java
String result = jsonValue.accept(new JsonValue.Visitor<>() {
    @Override
    public String visitNumber(Number value) {
        return "It's a number!";
    }
});
```

- You have compared your visitor with the available methods. Besides `visitNumber(Number value)`, the `JsonValue.Visitor` methods include `visitNull()`, `visitBoolean(boolean value)`, `visitString`, `visitArray`, `visitObject` and `visitMissing`.
- You know where the unimplemented ones lead. Implementing a subset is allowed, because each method you skip hands off to `visitDefault`.
- You have decided what `visitDefault` should do. Its default behavior is to throw, so the visitor above fails on a boolean or a string. Override `visitDefault` if the remaining types should pass without an exception.